An engineer who has built a new surgical instrument wants to be sure the regulatory homework is complete before anyone writes a study plan. For medical devices, Anthropic's clinical-trial-protocol skill in the anthropics/healthcare repository adds its own quality checks to the research step. The device needs a classification (Class I, II or III) and a product code. The regulatory pathway must be named: 510(k), De Novo, PMA or Exempt. A 510(k) calls for 3-5 predicate devices, found through the FDA's 510(k) Database; otherwise De Novo or PMA precedents are identified. Special Controls are listed if the device is Class II. The IDE risk determination, SR or NSR status under 21 CFR 812, must come with a rationale, and clinical data requirements must be understood. These results are preliminary and are not an official FDA determination.